Rust habit suggests filling in a request type with braces and field names, but the compiler rejects struct literals for types in the `anthropic` crate, Anthropic's beta SDK for the Claude API. Use methods instead. To give a request a system prompt, or any other optional field, call the method named after that field, as in `params.system("Be brief.")`. When a type needs several required fields, assemble it between `builder()` and `build()`.